**When a smaller declared window is ignored for a `[1m]` model ID in Claude Code**

You set `CLAUDE_CODE_MAX_CONTEXT_TOKENS` to 400000, yet Claude Code still assumes a 1M context window. This happens when the model ID is unrecognized and includes `[1m]`, whatever the letter case, because a value below 1M has no effect by itself on such an ID. A second environment variable makes Claude Code treat the ID as though `[1m]` were absent, so your value applies and proactive compaction stays on. Seeing a warning that the 200K limit isn't enforced is normal afterward for any declared window above 200K. That second variable is `CLAUDE_CODE_DISABLE_1M_CONTEXT=1`.